The path `/workspace/skills` is how the example Managed Agents agent on Amazon Bedrock refers to its skills. That value is stored under the key `path`, paired with a `type` of `sandbox_path`:

```json
{"path": "/workspace/skills", "type": "sandbox_path"}
```

When the beta Get Agent (Amazon Bedrock) endpoint of the Claude API returns this example agent, the two-key object appears as an entry of the top-level `skills` array.